Who actually writes the file when Claude decides to remember something across conversations? The application does. A Claude 4 or later model sends only a request for the operation, and the developer's code carries it out on infrastructure that the developer has chosen, in whatever location and form they prefer. All of the saved data stays inside the application. This arrangement is what it means for the Claude API's memory tool to operate client-side.